**If Canto wants its AI to get more autonomous, what does its CEO say about the employees?**

Wain Kellum pairs the two goals. In Anthropic's "Voice of the CEO" interview, the CEO of the digital asset management company Canto said he wants the company's AI-assisted areas to keep getting better and more autonomous. He also wants Canto to keep teaching everyone there to be a better builder, so that people can future-proof themselves and thrive in what comes next. Kellum framed this as an obligation: "I believe we owe it to our people to prepare them to thrive in this new era of how work gets done."